Advisers at an SEC-regulated wealth management firm keep asking to draft client notes with Claude, and the chief compliance officer has held off because she has no way to record and review those exchanges. Hadrius is built for her kind of firm: it is agentic compliance infrastructure for SEC- and FINRA-regulated firms. Its Claude Compliance API integration captures conversations and activity into a compliant books-and-records archive with automated surveillance, so advisers and broker-dealers can adopt Claude while meeting their recordkeeping and supervision obligations.

Conversation content is available through the Compliance API for Claude Enterprise, not for Claude Platform. On the Enterprise plan, the firm's Primary Owner is the only person able to enable the API, under Organization settings > API. The firm then creates an access key and follows the Hadrius setup guide.